The owner of a comic-book shop wants a monthly figure before approving a tool that drafts blurbs for new arrivals. The developer expects 2 million tokens sent and 400,000 tokens written by Claude Opus 5.

Claude Opus 5 is priced per million tokens (MTok):

| Item | Price / MTok |
| :--- | :--- |
| Input | $5 |
| Output | $25 |
| 5-minute cache write | $6.25 |
| 1-hour cache write | $10 |
| Cache read | $0.50 |

At base rates the month costs $10 for input plus $10 for output, or $20. The Batch API takes 50% off input and output, which brings the same volume to $10. The cache rows apply if the tool uses prompt caching to store and reuse a repeated prompt, such as the shop's style guide. The $0.50 read price belongs to Claude Opus 5; cache read prices differ by model.